# Worked Example: Adding a Dark Mode Toggle with Claude Code's Plan Mode

Suppose your application has a light theme and needs a dark mode toggle. Plan Mode, the Claude Code mode in which Claude researches a request and produces a plan before executing on any code, fits this job.

**1. Start in the project root.** Open the root directory of the project and run:

```
claude
```

**2. Turn on Plan Mode.** It lives in the Shift + Tab menu. Keep pressing Shift + Tab until the status bar shows "plan mode on".

**3. Describe what you want.** You talk to Claude Code in ordinary language, as you would with any AI assistant, and you should be as descriptive as possible:

```
My app needs a dark mode implemented across the entire app. Can you create a toggle switch on the header that allows a user to toggle between light mode and dark mode? I need you to find a good contrast color that works based on my existing light theme.
```

This prompt states the scope (the entire app), the control (a toggle switch), its location (the header), and the basis for the color choice (the existing light theme).

**4. Answer questions and read the plan.** Claude asks clarifying questions as it researches, then returns a detailed plan that it can execute.

**5. Accept and let Claude work.** If the plan looks good after your review, accept it. Claude works through it and may check in with you along the way, depending on your permission mode, the setting that controls how much oversight you keep. When the work is finished, you can see exactly what Claude did and how it reached its conclusions.